A release manager for an online ticketing service is comfortable letting Claude prepare a release but wants it to stop and wait for her before anything ships. Flatly forbidding the action would not help; she needs a pause.

The "Hooks as approval gates" play in Anthropic's AI-native SDLC playbook (August 21, 2026) covers this. A hook is a script that runs before Claude acts, and it can allow, ask or block. Allowing or blocking needs no human. "Ask" pauses the action until a specific person approves, which is what release gating needs.

The play sits in the Deploy stage because the release gate is the clearest case, but hooks run wherever Claude acts. The playbook's other examples are blocking edits to migrations and infra without a change ticket during the Build stage, and stopping the agent from editing test files during a fix task in the Test stage.